**The entity-compliance skill and registered agent services**

The entity-compliance skill in Anthropic's claude-for-legal corporate-legal plugin states that it does not replace a registered agent service for companies with complex multi-entity structures. Its reasoning is that CT Corp, National Registered Agents and similar services have dedicated compliance teams and direct state relationships. The skill describes itself as best suited to smaller organizations without agent support, or as a lightweight layer on top of agent data for organizations that do have that support.